**Why a requester can approve and merge Claude's change alone**

With a branch set to need a single approving review, the person who asked Claude for a code change is allowed to supply that approval and merge, with nobody else involved. GitHub blocks self-approval only for a pull request's author, and the requester isn't the author here. In Claude Tag, pull requests opened from a channel or DM are authored by Claude. If another reviewer should see the work first, that extra review has to be made a requirement in GitHub.